**Auto mode in Claude Code**

Auto mode is a permission mode in Claude Code that removes routine permission prompts. Instead of asking you to approve each tool call, Claude Code sends tool calls through a classifier. The classifier blocks three kinds of action, based on its own judgment: those that are irreversible, those that are destructive, and those aimed at something outside your environment. Routine work proceeds without stopping for your approval.